**Can I just delete a Bundle target's block to stop tracking it in Terraform? I want the Bundle to stay attached to our Claude Tag channel.**

Deleting the block on its own destroys the `anthropic_beta_claude_tag_bundle_target` resource, and that detaches the Bundle. To keep the attachment, use a `removed` block. The other route is to run `terraform state rm` on the resource and delete the block only afterward; the order matters.

The same two options keep a channel in Claude Tag when you stop managing its `anthropic_beta_claude_tag_slack_channel` resource, where a destroy would permanently remove the channel with its sessions and memory. The channel's `deletion_protection` blocks neither option. The Claude Tag API is in beta and limited to Claude Enterprise organizations.